**What a successful tunnel sign-in looks like**

An engineer at a furniture retailer is linking an inventory lookup service to Claude for store managers. She has been reading identity provider logs after each attempt, trying to guess whether the login finished. The service is an MCP server on a private network, reached through an MCP tunnel in Claude Enterprise, with OAuth handling member sign-in.

The connector's status in claude.ai answers her question directly. A connector is the entry that an Owner adds so that members can use the MCP server from Claude. From a device that can reach the sign-in URL (the authorization endpoint), she connects it in her own connector settings, signs in, and approves access. OAuth sign-in through the tunnel works if the connector then shows as connected. Any other result calls for the MCP tunnel sign-in troubleshooting entries. Checking the inventory tools is a separate test, done with a tool call.